The work is split when one company registers an Enterprise Frontier Safeguards (EFS) Amazon S3 bucket for its customer. On the customer's side, the sequence is to share the AWS account ID, bucket name and AWS region, deploy the CloudFormation stack with that same name in `BucketName`, and then say that the deploy is finished. On the company's side, it acts as the contact for anything the template file refers to the Console or Anthropic. Only the company runs the check called "Test setup".